**Q: Odd one. Claude called web fetch and my own client tool in parallel, and the response came back with `stop_reason: "tool_use"` and no fetched content. Bug?**

That is expected Claude API behavior. Web fetch is a server tool, so the API normally runs it during the request. When Claude calls web fetch and one of your client tools in the same group of parallel tool calls, the API returns the response with `stop_reason: "tool_use"` before that fetch has run. Run your client tool and send back its `tool_result` blocks. The API then runs the pending fetch. You still don't perform the fetch yourself or supply a `tool_result` for it.